# Decision guide: what to change in the Slack data analyst bot

The Claude Cookbook's Slack data analyst bot (April 8, 2026) wraps a Claude Managed Agents analyst agent in a Slack app. It is written in Python with the Anthropic SDK's beta session methods and Bolt for Python, and it initially runs in a notebook. Each of the following goals calls for a change in a different place.

| Goal | Where to make the change |
|---|---|
| A different analysis style | The agent's system prompt in `data_analyst_agent.ipynb` |
| Conversations that outlast a restart | Storage for `thread_sessions` |
| A bot that runs outside the notebook | A `.py` file on a suitable host |

**If the reports should read differently,** edit the agent, which is defined in the separate notebook `data_analyst_agent.ipynb`. Swap the system prompt and re-run that notebook. The run creates a new agent and writes its ID to `.env`, where the bot picks it up.

**If thread replies must keep working after a restart,** address `thread_sessions`. This dictionary maps a Slack thread timestamp to a session ID, and the bot continues only the threads found in it. Persist it to a database.

**If the bot should leave the notebook,** copy the code into a `.py` file. The line that starts it is:

```python
SocketModeHandler(app, os.environ["SLACK_APP_TOKEN"]).start()
```

This call blocks for as long as the bot is running. In Socket Mode, Slack delivers events over a WebSocket, so no public URL is needed. The requirement for a host is that it can hold a long-lived WebSocket connection; any place that can do so is suitable.